**Q: I'm reading `anthropic_beta_effective_spend_limits` in the Anthropic Terraform provider. What kinds of `source` can a row have?**

Seven. Each row in the data source's `items` list has a read-only `source` block, and its variants are `organization`, `organization_service`, `rbac_group`, `seat_tier`, `usage_tier`, `user` and `workspace`. The row's `scope` block has those same seven variants, so the names you learn for one carry over to the other.

Because `source` is read-only, the provider fills it in when it fetches the report and you never set it in your configuration. The provider is in public beta, and Anthropic notes that breaking changes may require updates to your configuration.